**Troubleshooting: usage credits are being spent while the Claude app is closed**

*Applies to:* Home Screen widgets that Claude makes in a chat in Claude for iOS. The feature is in beta on the Pro, Max, and Ultra plans and needs iOS 26.4 or iPadOS 26.4 or later.

**Symptom.** Usage credits go down, or auto-reload buys more, although you haven't opened the app.

**Cause.** A widget can keep working in the background. Once you are past your plan's usage limit, four kinds of widget activity draw on usage credits if credits are turned on: making a new widget, changing one, the answers a widget gets from Claude, and the safety checks Claude runs on a widget's actions. This happens even with the app closed, and auto-reload, if enabled, can purchase further credits.

Scheduled tasks are the other cause. For content like a morning digest, Claude sets up a scheduled task, and every run counts toward your usage limits. Runs past those limits spend credits when credits are on.

**What doesn't help.** Taking the widget off the Home Screen, signing out, and deleting the app all leave the task running.

**Fixes.**

1. Delete the widget, then look under Scheduled for its task. This check matters because deleting a widget doesn't stop a task that lives in a project or a task you created yourself.
2. Alternatively, turn off usage credits in Settings > Usage.
3. If only the task should end, ask Claude to stop it or delete it under Scheduled.

**After turning credits off.** Past the plan's limit and with no credits to use, a widget that asks Claude shows "Usage limit reached."